Log a hash of `system`, `tools` (keyed by name) and `messages` up to every replayed thinking block, and an accidental history edit becomes traceable: the hash changes on the request that follows the edit. These are the parts to which preserved thinking on the Claude API binds a thinking block, on models such as Claude Mythos 5.2. Check the application's code against that point, the first-break turn. Across the test set, the fraction of conversations that have such a turn serves as the baseline metric.